Henrik gets a test deployment working over an unencrypted address and sees no warning. He takes the silence as a sign that the setup is ready for production.

Claude apps gateway doesn't refuse plain HTTP, so a working connection proves nothing about encryption. In production, Henrik must serve `public_url`, the gateway's address, over HTTPS. He has two ways to do it. The gateway's own listener can handle TLS through `listen.tls`, or a TLS-terminating ingress can sit in front of plain-HTTP replicas. In both cases he sets `listen.public_url`. Two more items belong on his list. The identity provider (IdP) that signs developers in must also serve HTTPS in production. He should also set the `Strict-Transport-Security` header at the ingress.